Atlassian Teamwork Graph CLI is a plugin in the Claude marketplace, where it appears under the identifier `atlassian-twg-cli`. Atlassian describes it as its agent-first interface to a user's entire work context, which covers Jira issues, Confluence pages, Bitbucket pull requests (PRs) and connected third-party data sources. The listing calls it purpose-built for coding agents like Claude Code, used in the terminal or on the desktop.